**Console-only org on the Claude API, no parent organization. Steps to get the Activity Feed?**

There are two steps for a standalone Claude Console organization. First, an organization admin opens the Compliance page in the Claude Console at `platform.claude.com/data-controls/compliance` and turns on the **Compliance API** toggle. The change takes effect immediately. Second, create a new Admin API key (`sk-ant-admin01-...`) in the Claude Console, which reaches the Compliance API's Activity Feed. Do the steps in that order, creating the key after enablement. Skip the steps for Compliance Access Keys, because those keys are available only to organizations in a Claude Enterprise tenant. Self-service access applies to eligible standalone Console organizations.